**Getting tool calls back inside the allowed values**

A ticketing tool on the Claude API lists dozens of categories, and calls sometimes name a category that is not among them. This symptom points to strict mode being absent or to a list with too many entries. Trimming the number of allowed values is one repair, which means shrinking the enum. Demonstrating valid picks through sample inputs is the other, and that is done with `input_examples`.